Inheriting a container image from a former colleague, a ski resort's developer plans to generate morning snow reports with Claude on Amazon Bedrock using Anthropic's `ant` CLI. She has been reading the image's environment line by line to guess where requests will end up. The CLI can answer that directly. She runs `ant auth status` with the same region setting that the real job uses:

```bash
ANTHROPIC_BEDROCK_REGION=us-west-2 ant auth status
```

The `Bedrock` row should be marked `(active)`. This check matters because the latest `ant` version lets other settings take precedence over the Bedrock region: `ANTHROPIC_API_KEY`, `ANTHROPIC_AUTH_TOKEN`, a profile from `--profile` or `ANTHROPIC_PROFILE`, Workload Identity Federation variables, and other cloud platforms' settings. Any of them can redirect the request away from Bedrock. If the marker is missing, she unsets those and runs the check again.